# Memo to administrators: actions that put data beyond the Compliance API

**To:** Administrators of a Claude Enterprise organization
**Re:** What to export before making irreversible changes

The Claude Compliance API returns content only while that content exists. The four situations below end its existence. If you are required to keep the data, the copy has to be made beforehand.

**Setting a finite custom conversation retention period.** The period governs local session transcripts (sessions on users' machines), and it applies even when it is shorter than 6 years. Choosing a longer period later will not restore transcripts that have already expired. Export each transcript that must outlast the period before its time runs out.

**Tidying up Slack channels or workspaces.** Claude Tag session transcripts have no default retention period, which does not make them permanent. They are deleted when a channel is removed, when it is deleted in Slack, or when a Slack workspace is disconnected. Archive them at ingestion if they must be retained. Other remote (cloud) session transcripts have no default period either.

**Deletion of chats and cloud sessions.** Once chat content or a remote session transcript is deleted, the API cannot return it. Where such material must survive deletion, for example under a legal hold, have the integration write chat, file, artifact and remote session content to your own archive as it ingests them.

**Approving automation that calls `DELETE`.** A hard-delete through the Compliance API is permanent and has no recovery window; the caller of the endpoint controls it. A workflow that might issue one, such as enforcement of data loss prevention rules, should follow this order:

1. Retrieve the target content.
2. Archive it.
3. Issue the delete.